**Which connectivity problems does Claude Managed Agents catch when a session is created, and which slip through?**

`sessions.create()` returns a 400 when the environment's `limited` networking blocks the host of one of the agent's MCP servers. Two failures slip past it and appear only on first use: a wrong credential, and a blocked host that the agent reaches only from the sandbox at run time.

When a job depends on MCP servers, credentials or locked-down hosts, spend one cheap probe turn before the real kickoff:

```
Confirm you can reach <service> and list 1-2 items; don't start the task
```

Verify the reply, then send the real kickoff. A job with no external dependencies can skip the probe.